**Q: Doesn't everything Claude knows come from its training?**

No, training is one of two places. Everything Claude knows about the world was either baked into the model during training or is part of the current context. It follows that when a fact was not learned in training, Claude knows it only if it is part of the current context. Claude Academy's "How context affects Claude's performance and cost," in the "How AI works" collection, starts from this distinction between training and context and teaches where Claude's answers come from.